Message threads are a beta feature for apps built on the Claude API. They are an option for developers who don't want to send the whole conversation with every new message. Without them, the usual approach applies: the Claude API doesn't remember earlier messages, so the app saves each message in a list and sends Claude that full list whenever the user writes again.